"Who actually runs these things?" asks a developer building a garden-planning app. She has written her own frost-date lookup, and now she wants Claude to check seed catalogs online and keep notes between visits. She can't tell which parts need code on her server.

Claude Platform splits the tools Anthropic provides into two kinds. Server tools, such as web search, run on Anthropic's infrastructure. Client tools, such as the memory tool, have a schema that Anthropic defines, but her application handles their execution. The catalog search therefore runs on Anthropic's side, while the note-keeping calls are hers to carry out.

Declaring them works the same way for both kinds. Server tools and client tools go in the `tools` array of her Claude API request, right beside user-defined tools like the frost-date lookup. Supported models vary by tool and by tool version.